Every Monday, Amara opens a new coding session on her research lab's analysis pipeline and pastes in the same note: how to run the tests, which folder holds the data loaders, how the pieces fit together. When she forgets the note, Claude has to work it all out again by reading the repository.

Claude Code has a home for this kind of information, the CLAUDE.md file. Whatever Claude should remember across sessions belongs there, so it does not have to rediscover it from scratch. Such a file can hold commands, important notes and a description of the architecture.

This matters especially when Amara runs `/clear`, which wipes the context (Claude's working memory) and leaves no memory of the previous session. Her Monday note fits CLAUDE.md better than the conversation.